Samir's validation step rejects unknown values when it imports role grants, and this morning it flagged `managed` on a row about a whole connector. He had allowed only the two tool-access words there.

His importer reads the Claude API's List RBAC Role Permissions endpoint, a beta endpoint that is available to Claude Enterprise organizations only. When a permission's `resource` has type `connector` (one connector, identified by `connector_id`) or `all_connectors` (no identifier), its `action` can come from three families:

- a tool-access action: `use` or `always_allow`;
- the scope action: `grant`;
- an authentication-method action: `interactive` or `managed`.

```json
{
  "action": "managed",
  "resource": { "type": "all_connectors" },
  "type": "rbac_role_permission"
}
```

The flagged `managed` value is a valid authentication-method action. Samir widens the accepted set for both resource kinds to all five values.